Microsoft Foundry has two hosting options for Claude: Hosted on Anthropic and Hosted on Azure. Claude Opus 5.6 is available on Foundry only as Hosted on Anthropic. Claude Sonnet 5.6 is available with both options. The choice affects features too, since Hosted on Azure supports only the basic versions of the server-side web search and web fetch tools, `web_search_20250305` and `web_fetch_20250910`.